**Resuming a saved conversation that once fell back to another model**

Applications often store a transcript and continue it days later, sometimes from a different service than the one that started it. If the original service used server-side fallback on the Claude API, the resuming service has one extra requirement. Server-side fallback is the beta feature that retries a refused request on another model when `fallbacks` is set.

1. **Load the transcript and look for `fallback` blocks.** These content blocks come from responses in which a model refused and a fallback followed. They are useful for diagnosis too: each refusal's category is given there, so a saved block tells you what kind of refusal led to that handover.

2. **Send the beta on the resumed request.** Use `server-side-fallback-2026-07-01`. The API accepts a `fallback` block in the history only when a `server-side-fallback` beta is present, and having sent the beta at the start of the conversation doesn't cover later requests.

3. **Keep sending it.** The block is replayed with the history on each later turn, so every request of the conversation needs the beta.

Suppose a conversation with `claude-sonnet-5-6` fell back on its second turn, and a separate worker now resumes it without the beta. The API answers with a 400 `invalid_request_error` of this form:

```text
messages.{i}.content.{j}: Input tag 'fallback' found using 'type' does not match any of the expected tags: {tags}
```

The wording suggests an unknown block type, but the cause is the absent beta. Add the beta to the worker's request and send it again. Setting the beta in code shared by every service that handles these conversations prevents the same gap elsewhere.